**`Components will be discovered at installation` and `Component summary not available for remote plugin`**

These two notes can appear in the **Will install** section of the details pane in Claude Code's `/plugin`. They apply to plugins for which Anthropic has no published component data. `Components will be discovered at installation` marks a plugin stored inside the marketplace, the catalog it is installed from. `Component summary not available for remote plugin` marks one fetched from elsewhere. For such plugins, the section may instead show what the marketplace entry declares.